Reloading a VS Code window does not erase the side questions you asked Claude Code in its extension (v2.1.227 or later), because they are stored as a thread. Only the 20 most recent exchanges are retained. You can wipe the thread yourself with the side question panel's trash icon. Otherwise it expires according to `cleanupPeriodDays`, as long as Claude Code is able to safely work out the retention period. These threads are built from the questions you ask with `/btw`.